`IZoomVideoSDKCameraDevice`, `IZoomVideoSDKMicDevice` and `IZoomVideoSDKSpeakerDevice` represent cameras, microphones and speakers in the Zoom Video SDK for Windows. The Windows API reference in the Zoom plugin gives all three interfaces an identical set of methods. Two of them return strings as `const zchar_t*`, and the third returns a `bool`:

| Method | Returns |
|---|---|
| `getDeviceId()` | `const zchar_t*` |
| `getDeviceName()` | `const zchar_t*` |
| `isSelectedDevice()` | `bool` |